In the `anthropic-sdk-typescript` repository, `CLAUDE.md` describes how to retire an option ahead of a breaking release: keep it working, mark it deprecated in the language's usual way, and remove it at the next breaking release. Passing the option should cause a failure only when the old behavior can't be honored at all. The file also calls a breaking release rare and a maintainer's decision, so a small change that is technically breaking does not justify one, and the PR describes its compatibility impact instead.